**Q: Can I just treat the Zoom Rivet sample repos as the definitive reference and copy from them?**

The Rivet SDK skill in the partner-built Zoom plugin for Claude (GitHub repository anthropics/knowledge-work-plugins) advises against that. It recommends using the Zoom Rivet sample repositories as patterns and not as a strict source of truth. Its validation turned up drift in the samples, including older Team Chat doc paths (`team-chat-apps`), inconsistent environment variable names, and README commands that imply one port while receivers may use another. The skill also recommends going back to the TypeDoc documentation and the changelog and checking them again before each release.